A brand manager at a sneaker company wants a different approach to parody accounts and domain squatters. Her colleague in litigation wants to revise the point at which a warning letter becomes a lawsuit. They assume they are editing the same setting.

In the ip-legal plugin from Anthropic's claude-for-legal repository, these sit in two separate profile sections, both listed by `/ip-legal:customize`.

Brand protection covers the enforcement posture on marketplace takedowns, on domain squatters, and on parody / fair use calls. The brand manager's change belongs here.

Enforcement posture covers when to send a cease-and-desist (C&D) versus a cure letter versus a suit, along with escalation triggers by infringement type. The litigator's change belongs here.

Each of them can name the section or describe the change in their own words, and neither has to re-run the cold-start interview that created the profile.